**An MCP server refuses Claude Code's `form` and `url` capability**

When an MCP server turns down the elicitation capability that Claude Code declares, check which SDK the server was built with. Claude Code sends `elicitation: {form: {}, url: {}}` on some connections to say that the server may request user input by form or by browser link, and a declaration containing those two keys is what can be refused. Servers built on Java MCP SDK 0.17.0 or earlier can behave this way. For help, look up "MCP server rejected the elicitation capability" in the Claude Code docs.